Hana maintains a publishing pipeline with about forty Agent Skills. She has been pasting the text of her house-style skill into a helper agent's instructions so that it knows the rules from the first moment, and now she is tempted to load all forty the same way.

The Claude Agent SDK offers the `skills` field on `AgentDefinition` for this. It is a list of skill names whose content is preloaded into the subagent's context at startup. There is a cap: only the first 32 distinct names in the list get preloaded, so forty will not all load. Hana can list just the essential ones, since unlisted skills can still be invoked through the Skill tool. In TypeScript:

```typescript
const agents = {
  "copy-editor": {
    description: "Edits articles for house style.",
    prompt: "You are a copy editor.",
    skills: ["house-style", "headline-rules"]
  }
};
```